**How many tracing knobs does the Anthropic SDK have? One line each, please.**

There are six OpenTelemetry settings, given here by their Python names:

- `traces.content_mode` includes prompts and responses in spans.
- `traces.max_content_bytes` changes each span's content limit.
- `conversation_id` links several calls into one conversation.
- `tracer_provider` chooses the provider that receives the spans.
- `propagation` controls the trace context and baggage headers on requests.
- `open_telemetry` turns spans off for one client.

You can set them in code, though the C# SDK has no `propagation`. Four also have an environment variable: `ANTHROPIC_OPEN_TELEMETRY_TRACES_CONTENT_MODE`, `ANTHROPIC_OPEN_TELEMETRY_TRACES_MAX_CONTENT_BYTES`, `ANTHROPIC_OPEN_TELEMETRY_PROPAGATION` and `ANTHROPIC_OPEN_TELEMETRY`. The conversation ID and the tracer provider are set in code. Passing `open_telemetry` to the client overrides those environment variables as a whole.